Customer prep work and enterprise document creation are two tasks that, according to Anthropic, once took hours and can be automated with Claude. The Anthropic webinar that cites them also explains when such automation applies more broadly, namely to specialized tasks, repeatable workflows and complex processes with multiple steps. The feature that webinar covers is Agent Skills.